`dex-analysis`, a component of the Allium plugin for Claude, is described in its marketplace listing as a methodology playbook for analyzing DEX/AMM trade, liquidity and pricing data on Allium. DEX stands for decentralized exchange and AMM for automated market maker. The playbook covers Uniswap, PancakeSwap, PumpSwap/Pump.fun, Orca and Pendle, aggregators (0x, 1inch), and perp DEXs like Hyperliquid.